**Gap analysis: what is left after the operator's tests pass**

The operator of a self-hosted Claude Managed Agents deployment can test an OAuth authorization server that accepts workload authorization grants, the signed JWTs that the deployment exchanges for MCP server access tokens. The coverage is narrow: one test tries the `agent_id` check and expects `invalid_grant`, and another tries the `scope` check and expects `invalid_scope`. Three gaps remain.

**Gap 1: the other grant checks.** Confirm each untested check in the server's configuration. If one can't be made, stop accepting grants. The same applies when the authorization server or the MCP server serves several tenants. In both cases the operator should first ask their Anthropic account team. Keycloak, set up with its dedicated guide, is the only exception for missing checks.

**Gap 2: key freshness.** The administrator trusts the deployment's issuer URL and the key set at its `jwks_uri`, both obtained from the operator. Verify that a fetched set is kept no longer than 5 minutes. Where the set was pasted, verify that someone swaps in each whole new set at once, in any registered client as well.

**Gap 3: the MCP server.** It must verify or introspect each token before acting, covering issuer, expiry, scope, and audience. Probe it twice:

| Token sent | Required answer |
|---|---|
| Working token, two letters near its end swapped | `401` |
| Valid token for another audience | `401` |

Then read the error handling. A missing or invalid token gets `401` and a missing scope gets `403`. After a tool has started, any failure must be a tool error, or the deployment can resend the request and the tool runs twice.